**Five mistaken beliefs about where Claude's effort parameter works**

Effort is the setting that trades thoroughness for token efficiency, sent as `output_config.effort` on a Messages API request. Each belief below is wrong.

1. *"A model with effort on the Claude API has it in the clouds too."* Claude Mythos Preview disproves this. It supports effort on the Claude API, yet no list for Amazon Bedrock, Amazon Bedrock (bedrock-runtime), Claude Platform on AWS, Claude Models on Google Cloud or Microsoft Foundry names it.

2. *"The two Bedrock platforms are interchangeable for Messages API calls."* Seven models have Messages API effort listed on Amazon Bedrock (bedrock-runtime) and not on Amazon Bedrock: Claude Fable 5.2, Claude Mythos 5.2, Claude Opus 5.6, Claude Opus 4.6, Claude Opus 4.5, Claude Sonnet 5.6 and Claude Sonnet 4.6.

3. *"Then bedrock-runtime must cover everything Amazon Bedrock does."* Claude Mythos 5 runs the other way. Within AWS, its only effort listing is the Amazon Bedrock Messages API. Managed Agents on Amazon Bedrock, bedrock-runtime and Claude Platform on AWS all leave it out.

4. *"Microsoft Foundry hosted on Azure includes the newest Opus model."* Claude Opus 5.6 is not on its effort list. Nor are Claude Opus 4.7, 4.6 and 4.5, Claude Sonnet 4.6, or any Claude Fable or Claude Mythos model. No platform lists fewer than its seven Messages API models: Claude Opus 5.5, Opus 5, Opus 4.8, Sonnet 5.6, Sonnet 5.5, Sonnet 5 and Haiku 5.5.

5. *"Effort's data handling status has no conditions."* Requests to `/v1/messages` with `effort` are HIPAA eligible and also eligible for zero data retention, but the zero data retention eligibility is subject to restrictions on Covered Models.